**Q: My work sign-in to Claude Code lapsed and I'd rather just use my personal account on this laptop for now. Can I, and will the company's settings still be in force?**

You can, provided the computer's managed settings allow that account. After your organization sign-in ends, run `claude auth login` in your terminal and select your own account rather than the organization.

The company's settings won't follow you. Settings from the Enterprise Admin Console stop applying to Claude Code on that computer once you switch to your own account, and the same is true if you sign out. To get them back, run `claude auth login` again and select the organization.